**Two Claude calls in the Pinecone RAG tutorial**

The Claude Cookbook's Pinecone RAG tutorial (February 18, 2024, Python, written for claude-2.1) makes two calls to Claude. The first turns the user's question into search keywords. The second answers the original question from the product descriptions that those keywords retrieved from the Pinecone index. Both go through the helper `get_completion`, each with its own prompt-building function.

```python
keyword_json = "{" + get_completion(create_keyword_prompt(USER_QUESTION))
# ... embed the keywords, query Pinecone, fill results_list ...
answer = get_completion(create_answer_prompt(results_list, USER_QUESTION))
```